An architect's firm is prototyping an agent that renames and sorts drawing files. The developer wants to watch it work on her desktop while she experiments, then have it run in the firm's AWS account once it behaves. She assumed this meant keeping two separate agents.

With Claude Managed Agents on Amazon Bedrock, in beta, the location is a per-session decision. The agent's built-in tools, called its agent toolset, execute in a sandbox that lives either in the developer's own AWS account or on the developer's own machine.

Each time she creates a session, she sets `environment_id` to the Amazon Resource Name (ARN) of the sandbox. For the AWS account, that is the ARN of her Amazon Bedrock AgentCore Runtime or one of its endpoints. For her desktop, it is her Amazon Bedrock project's self-hosted environment ARN.